Rahul maintains a staffing system for a chain of bike shops. When people join or leave a shop, he wants the roster of that shop's common area in Zoom Team Chat to match without manual edits.

The area is a shared space, and the Zoom Team Chat API manages its members at `/chat/spaces/{spaceId}/members`. The Team Chat reference in the partner-built Zoom plugin for Claude lists three methods on that path:

```
GET    /chat/spaces/{spaceId}/members  listSharedSpaceMembers
POST   /chat/spaces/{spaceId}/members  addSpaceMembers
DELETE /chat/spaces/{spaceId}/members  deleteSpaceMembers
```

`GET` lists the shared space's members, `POST` adds members to it, and `DELETE` removes members from it. Rahul's sync job can list the current members, compare them with his staffing records, add the newcomers and remove those who left.